# Where a Claude Tag Credential Goes: Hosts and Paths

Two fields decide which of Claude's requests receive a Bundle credential in the Claude Tag API, a beta for Claude Enterprise organizations only. The required list `allowed_hosts` names the hosts that get the credential. The optional list `path_prefixes` narrows it to certain URL paths, and omitting that list means that every path gets the credential.

Both fields are sent when the credential is added, along with `display_name` and `auth`, in a request to `POST https://api.anthropic.com/v1/organizations/claude_tag/bundles/{bundle_id}/credentials`. The API answers with the new credential. Acceptance is all or nothing: one refused field, whether a host or a name, means that nothing is stored.

Google credentials show what belongs in the host list. With the type `gcp_service_account_key`, Claude Tag obtains an access token from Google and attaches it to Claude's request. The list therefore holds the hosts of the Google APIs that Claude calls, and Google's token host doesn't need to be there. This Python SDK call lists one host for read-only Cloud Storage access:

```python
from pathlib import Path
import anthropic

client = anthropic.Anthropic()

credential = client.beta.organization.claude_tag.bundles.credentials.create(
    "capp_011CZkZjLP1cWxj5EtMmdgbq",
    display_name="Cloud Storage reports",
    allowed_hosts=["storage.googleapis.com"],
    auth={
        "type": "gcp_service_account_key",
        "key": Path("service-account-key.json").read_text(),
        "scope": "https://www.googleapis.com/auth/devstorage.read_only",
    },
)

print(credential.id)
```

The first argument is the Bundle ID, and `credential.id` holds the ID of the credential that was created. Because the call sets no `path_prefixes`, requests to any path on `storage.googleapis.com` get the credential.